**The person I need to send my Claude Slides deck to can't open the share link. What are my options for getting it to them?**

Send them a file. Open the deck in Claude Slides, use Download, and pass the result along. The formats you can save include:

- Web page (.html)
- Current slide as an image (.png)
- PowerPoint, current fonts
- PowerPoint, basic fonts

The .png option captures only the slide you're on, which suits a case where someone needs a single chart. For the whole deck, choose the web page or one of the two PowerPoint versions. This route is useful because people you invite through Share need a Claude account.